**Runbook: retiring a Claude Managed Agents environment from Ruby**

Use this procedure when a team stops using an environment, the configured place where Managed Agents sessions run. A session is one run of an agent and references its environment by ID. The Ruby SDK exposes these operations under `client.beta`.

**1. Confirm the target.** List the environments, then fetch the one you intend to retire.

```ruby
environments = client.beta.environments.list
env = client.beta.environments.retrieve(environment.id)
```

**2. Archive it if sessions are still in use.** An archived environment becomes read-only, and sessions that already exist carry on.

```ruby
client.beta.environments.archive(environment.id)
```

**3. Review a session before removing it.** No stream is needed for this. The event list can be polled, and `auto_paging_each` continues through all pages so that the loop does not stop after the first one. Each event's `type` is a Symbol, which matters if you filter on it: compare with `:"agent.message"` and not with a String.

```ruby
client.beta.sessions.events.list(session.id).auto_paging_each do |event|
  puts "#{event.type}: #{event.id}"
end
```

**4. Delete sessions you no longer want.** The session ID is the only argument.

```ruby
client.beta.sessions.delete(session.id)
```

**5. Delete the environment only when it is unreferenced.** Deletion has a precondition: it works only if no sessions reference the environment. While any session still points at it, archiving is the operation available for winding it down.

```ruby
client.beta.environments.delete(environment.id)
```